Luis handles IT accounts at a consultancy and clears out old logins once a month. Last Tuesday one analyst resigned and another moved to the marketing analytics group. Both had been working with the model under the firm's Specialized Access grant in Anthropic's Cyber Verification Program, and each had a scheduled job running under a service identity.

A monthly sweep is too slow for the program's offboarding requirement. Under Red Team Access and Specialized Access, the customer must remove departed or reassigned Approved Users from the Granted Workspace (the workspace the grant covers) within 3 business days. Reassignment counts just as departure does, so both analysts must go. Their workload identities, the identities used by those scheduled jobs, must be removed within the same 3 business days.